Connecting Safety Cases and Access Transparency records with individual customers is easier when a platform has kept the right log all along. Under Enterprise Frontier Safeguards (EFS) on Claude Platform, each entry needs two values stored side by side. One is the user profile ID, the value sent in the `anthropic-user-profile-id` header. The other is the response's message ID, which begins with `msg_`, and an entry is written for every response that includes one.